**Deployment order for a Claude Tag data agent**

A Claude Tag data analytics agent in Slack should be deployed in a specific order, Anthropic's data team advised on August 13, 2026:

1. Permissions come first.
2. Distribution comes second.
3. Telemetry runs from day one.
4. The knowledge index is wired in as soon as the data path is stable.
5. Analytics skills come last.

For the final step, the team says to create the data-access skill first and let real questions show which analyst skills (forecasting, cohorts, funnels) co-workers actually need.